**Q: I installed the commercial-legal plugin from anthropics/claude-for-legal and assumed I could call vendor-agreement-review directly as its own command. Am I missing something?**

You can't invoke it directly. Its frontmatter marks it as not user-invocable:

```yaml
name: vendor-agreement-review
user-invocable: false
```

The description labels it a reference skill, and another command brings it in. The entry point is `/commercial-legal:review`, which loads vendor-agreement-review when it detects a vendor MSA, a services agreement or a similar document. To have an inbound vendor contract checked against your playbook, run `/commercial-legal:review` on it, and the vendor review instructions are loaded once the document is recognized as that kind of agreement.